`bundle_attachment_not_supported` is an HTTP 400 error from Claude Tag's Create Bundle Credential endpoint, the beta call `POST /v1/organizations/claude_tag/bundles/{bundle_id}/credentials` that stores a secret for an outside service in a Bundle. The code appears in `error.details.error_code` when the Bundle has an attachment that this API does not support editing. Because of that attachment, the Bundle can be changed only in claude.ai.